**Q: Isn't Anthropic's life sciences AI guide only about lab research?**

No. The Enterprise AI Transformation Guide for Life Sciences, published by Anthropic, starts by identifying high-impact AI use cases across four areas: R&D, clinical development, regulatory affairs, and commercial functions. Research is only one of them. The guide then walks through how to build business cases that win cross-functional support while meeting compliance requirements. It covers what matters at each of the three steps in Anthropic's approach to adoption, which are to lay the foundation, launch a pilot, and scale impact.